**Q: My status bar fits only one usage number, and I want it to change color near the limit. Do I need to pick thresholds and choose the meter myself in the TypeScript Agent SDK?**

A: The server makes both choices for you. In each row of `rate_limits.limits` on `SDKUsageReport`, the experimental structured `/usage` report, `severity` is the server's reading for a meter's color, such as `normal`, `warning` or `critical`. `is_active` is `true` on the row the server picks for a single-value indicator to show.

```typescript
// report: SDKUsageReport
const row = report.rate_limits?.limits?.find((r) => r.is_active);
```

Watch your version. Before Agent SDK v0.3.277, the type declared `severity` and `is_active` as optional and nullable, and a row could arrive without them.